**Connector tokens in Claude for M365: per user or not?**

By default, not per user. The IndexedDB database `claude-mcp-gateways` holds client registrations, along with access and refresh tokens, for the connectors a user has authorized. Entries are scoped to the connector's address, so anyone who reaches the same store on the device shares them.

One kind of entry is different. If it was made while signed in to an organization that manages the add-in from the Enterprise Admin Console, it also holds the IDs of that organization and of the user's account. Claude for M365 uses such an entry only while that account is signed in to that organization.